**First steps for a catalog-cleaning job**

A used-book marketplace wants Claude to clean up messy seller spreadsheets, and its developer would rather not write the code that drives tools turn by turn. Claude Managed Agents (beta) fits, because it supplies the agent loop as managed infrastructure. Setup in the Python SDK takes two calls.

The first creates the agent, a definition holding its name, model and tools. The `agent_toolset_20260401` entry provides built-in tools that run in the session sandbox.

```python
agent = client.beta.agents.create(
    name="Task Runner",
    model="claude-opus-5-6",
    tools=[{"type": "agent_toolset_20260401"}],
)
```

The second starts a session, which stores history server-side:

```python
session = client.beta.sessions.create(
    agent={"type": "agent", "id": agent.id, "version": agent.version},
    environment_id=environment.id,
)
```

The `agent` argument points to the definition by both `id` and `version`. The `environment` variable stands for an environment that already exists, and its ID goes in `environment_id`.